At a custom T-shirt shop, the printer sometimes spits out the same job sheet twice. The sheets are queued by a Python server each time a notification arrives from Claude Managed Agents, and the logs show two requests about one state change.

Managed Agents webhook deliveries can be retried, so one event may reach the endpoint more than once. The key for spotting a repeat is `event.id`: it identifies the event, not the delivery, and every retry carries it unchanged. The handler remembers each ID it has processed and acknowledges a repeat with 204 without acting again.

In Flask, directly after `client.beta.webhooks.unwrap()` has returned `event`:

```python
if event.id in seen_event_ids:
    return "", 204
seen_event_ids.add(event.id)
```

Here `seen_event_ids` is the shop's own record of handled events. The check sits before the dispatch on `event.data.type`, so the code that queues a job sheet is skipped for retries.